Before migrating an alt-text generator for a stock-photo library, its maintainer forecasts costs by taking last month's output token count and applying the new model's price. The current Claude API setup runs without thinking, the reasoning a model does apart from its visible response. On the target model, thinking is always on.

The forecast may be too low. A workload that ran without thinking can bill more output tokens after moving to a model where thinking is always on, even if the captions look the same length.

On such models the main control over thinking spend is the effort parameter, `output_config.effort`. The maintainer should test each accepted effort level on an evaluation, in separate sessions, and see whether a lower one still does the work. Disabling or budgeting `thinking` returns a 400 on some current models, and lowering `max_tokens` merely truncates responses.